The `capacity-plan` skill belongs to the Operations plugin in Anthropic's knowledge-work-plugins GitHub repository. It plans resource capacity through workload analysis and utilization forecasting, analyzing a team's capacity and planning how resources are allocated. A user invokes it as a slash command followed by an argument, which the skill's argument hint gives as `<team or project scope>`:

```
/capacity-plan $ARGUMENTS
```